**Code Review for Claude Code: how a review runs**

Code Review for Claude Code works in two stages when it reviews a GitHub pull request. First, multiple agents analyze the diff and the surrounding code in parallel, and each agent looks for a different class of issue. A verification step follows, checking the results against actual code behavior in order to filter out false positives. Team and Enterprise plans offer the feature, though not to organizations with zero data retention enabled.